**`tool_removal` and its counterpart `tool_addition`**

`tool_removal` is a block that takes a tool away partway through a Claude API conversation, and `tool_addition` is the block that brings one in. Either is placed in a system message appended to the conversation, and the request needs the beta header that applies to the case. They replace edits to `tools`, which on Claude models with preserved thinking would make existing thinking invalid for any tool other than a deferred one. The same method is used when an MCP server or a plugin connects.